**I glanced at the Intuit Developer plugin for Claude, and I think it comes with just one piece, the one that builds QuickBooks apps. Have I got that right?**

Not quite. The Intuit Developer listing in the Claude marketplace shows two included components. The one you remember is `build-quickbooks-app`, which is for building or integrating QuickBooks through the Intuit Developer Platform. The other is `connect-to-intuit-developer-platform`, which connects Claude Code or Codex to the Intuit Developer Platform and diagnoses platform-session access. One handles the integration work, and the other handles getting connected to the platform.